**Asking Claude for a mockup, prototype, or one-pager**

A request such as "Make a one-page visual summary of this launch plan" has Claude lay the plan out on a single page that you review before passing it along. Shareable one-pagers, along with visuals, mockups, and prototypes, are what Claude Design makes. You can request them from a conversation in unified Claude, where chat and Cowork share one thread. That experience covers Pro, Max, and Ultra plans, plus Team and Enterprise plans that have **Chat and Cowork unified** switched on.